**Two retry forms for a `fallback_credit_token`**

A `fallback_credit_token` comes with some refusals from Claude's beta Messages API and refunds the cache-miss cost of a retry on the fallback model. One retry form resends the same request body: `system`, `messages`, `tools`, and other render-shaping fields. The other sends that body plus one appended `assistant` message containing the refusal's partial text, with trailing whitespace stripped from the final text block, and its paired server-tool blocks. The token also authorizes the appended turn as an assistant-prefill continuation on models that otherwise disallow prefill. Some tokens accept only one form.